**Printed the session duration in my Claude Code status line and got a huge number. Bug?**

No bug: the value is in milliseconds. Claude Code's status line JSON reports elapsed session time in `cost.total_duration_ms`, so a session of 125 seconds shows up as 125000. Convert it before printing. Divide by 1000 to get whole seconds, divide those seconds by 60 for minutes, and take the seconds modulo 60 for what's left over. In Bash:

```bash
input=$(cat)
DURATION_MS=$(echo "$input" | jq -r '.cost.total_duration_ms // 0')
DURATION_SEC=$((DURATION_MS / 1000))
MINS=$((DURATION_SEC / 60))
SECS=$((DURATION_SEC % 60))
echo "${MINS}m ${SECS}s"
```

With 125000 as input, this prints `2m 5s`.